Suppose thinking blocks start showing up in the middle of your Claude tool loop. Or you are sizing output limits and projecting cost for a job that makes many tool calls, where `max_tokens` applies per request and does not bound the whole loop. Or your agent has to choose each move based on the latest tool result. All three cases point to one Claude Platform feature, interleaved thinking, in which Claude reasons between its tool calls.